**What reviews an unprompted email in an Auto mode task**

An email can leave a user's mailbox without any person reading it once an administrator gives the local Microsoft 365 connector's send or calendar tools an `allow` in `toolPolicy` and a Claude Desktop task runs in Auto mode. Each call gets one of two outcomes: it goes through unprompted, or it is refused. A run of several consecutive refusals makes Claude turn to the user. The component making these decisions is Auto mode's safety classifier.